Will Medicare pay for this laboratory test, this procedure, this piece of durable medical equipment, or this injectable drug given in a medical setting? Medicare Part B coverage policies answer such questions for medical services across the United States, setting out both whether payment happens and the circumstances required for it. To search those policies, retrieve them and monitor them from within Claude, a user adds the CMS Coverage connector, which is limited to Part B and leaves out Part A inpatient coverage and Part D formularies.